To learn which Claude API conversations lose their `thinking` blocks, the turn where it happens, and the reason, captured multi-turn sessions are replayed with `"drop_block"`. Each edit that your code makes to the `system` prompt, `tools`, or prior messages is then swapped for its matching pattern in "Change tools or instructions without failing the prefix check", with a new measurement after each replacement. In Claude Code, this replay and repair work forms the Measure and Fix steps of the `claude-api` skill's `/claude-api preserved-thinking-migration` subcommand.